Given a session ID, you can pull that session's workspace out of a Kubernetes deployment of self-hosted Claude Managed Agents in two moves. List the sandboxes in the environment's namespace, find the row whose `anthropic.com/session-id` label matches, and note its `SANDBOX` value. On Google Kubernetes Engine, list `sandboxes` and take `NAME`. Then stream a tar archive out of the `worker` container with `kubectl exec`:

```bash
kubectl -n cma get sandboxclaims -o 'custom-columns=NAME:.metadata.name,SESSION:.metadata.labels.anthropic\.com/session-id,SANDBOX:.status.sandbox.name,CREATED:.metadata.creationTimestamp'
SANDBOX=<sandbox-name>
kubectl -n cma exec "$SANDBOX" -c worker -- tar -C /workspace -cf - . > "$SANDBOX.tar"
```